A home-care scheduling company with HIPAA-ready Claude API access hits a puzzling response. An engineer drafts a support ticket to Anthropic with the full failing request, patient name and diagnosis included. Another proposes naming workspaces after individual clients.

Both ideas put protected health information (PHI) where the Business Associate Agreement (BAA) doesn't expect it. Under the BAA, these fields are not expected to contain PHI:

* Workspace names
* User information (name, email, phone number)
* Billing data
* Support tickets

The engineer should strip the patient details from the ticket and describe the failure without them. Workspaces can take neutral names such as a team or environment. PHI typically appears in message content, attached files, and the file names or metadata associated with message content.